**Organization invites: expiration**

Organization invites are one of the resources the Admin API manages, alongside members, workspaces, and API keys. Each invite expires after 21 days. The period is fixed, and there is no way to configure a longer or shorter one. Invite endpoints apply to both Claude Console and Claude Enterprise organizations. Deleting pending invites you no longer need is a recommended practice.